The ticket-triage skill in Anthropic's customer-support plugin tells Claude to check available sources for duplicates and known issues before routing a ticket. It names three: the support platform, searched for similar open or recently resolved tickets; the knowledge base, checked for known issues or existing documentation; and the project tracker, checked for an existing bug report or feature request. Claude then recommends a team or queue to handle the ticket, based on its category and complexity.